**Revoke call for Claude API keys: is it beta, and what type comes back?**

The Revoke API Key endpoint, `POST /v1/organizations/api_keys/{api_key_id}/revoke`, is documented among the beta organization endpoints in the Claude API reference. A successful call returns a `BetaAPIKey` object, which describes the API key that you targeted. In the reference's example 200 response, that object has `type` set to `"api_key"` and carries fields such as `id`, `name` and `status`. Keep in mind what the call does before you try it out just to look at the response: it turns the key off permanently, and the change can't be reversed.